**Running Claude Opus 4.7 today, trialing Claude Sonnet 5.5. Will reasoning between tool calls show up in the same place on both?**

Yes. On both Claude Opus 4.7 and Claude Sonnet 5.5, reasoning between tool calls always appears in thinking blocks. The complete set of models with this behavior is:

- Claude Opus 5.6, Opus 5.5, Opus 5, Opus 4.8, and Opus 4.7
- Claude Sonnet 5.6 and Sonnet 5.5
- Claude Fable 5.2, Fable 5.1, and Fable 5
- Claude Mythos 5.2, Mythos 5.1, Mythos 5, and Mythos Preview

This describes where the reasoning lands when there is some. It doesn't promise a thinking block in every response, because a Claude API request that only processes tool results can skip thinking.